**Q: How do I force Claude Approvals to re-evaluate without pushing anything?**

With write access to the repository, post a new pull request comment that has this alone on its first line:

```
@claude approvals rerun
```

Claude Approvals then evaluates the latest commit again. Classifiers, meaning Code Review or custom classifiers that the policy uses, can run again as part of this, and those runs are billed.

A pull request from a fork needs more care. Read the change first. Then put the latest commit's full SHA after the command, and make the command plus SHA the only text in the comment, with nothing else on any line.